**Design note: layering a Python computer use agent on Claude Platform**

This design covers an agent that handles calls from the `computer_toolset_20260801` toolset in its own code. The work divides into four parts: the computing environment, the action handlers, the processing of Claude's tool calls and the agent loop. No part defines input schemas. Computer use is schema-less, meaning the schema lives in Claude's model and is closed to change, so handlers read the inputs as Claude sends them.

**Routing belongs to the processing layer.** It walks `response.content` and passes on only the computer calls:

```python
for block in response.content:
    if block.type != "tool_use" or block.toolset_name != "computer":
        continue
```

If the request also declares the bash tool, the text editor tool or a custom tool, those calls take a different path.

**Dispatch belongs to the handler layer.** One function receives `block.name`, the member action being requested, and `block.input`. A `match` statement picks the implementation: `case "screenshot"` returns the captured image, and `case "type"` types `tool_input["text"]`, where `tool_input` is the block's input. Any member that is unknown or not yet implemented raises an error.

**Failure state belongs to the processing layer.** Raising suits this split, because the caller wraps each handler call in `try`. It sets `failed = False` before looping over the blocks. On an exception `err`, the result's `content` becomes `f"Error: {err}"`, its `is_error` becomes `True`, and `failed` flips to `True`. Every later computer block in that turn bypasses the handler and receives `is_error: True` with the text "Not executed: an earlier computer action in this turn failed." An unimplemented member thus halts the turn's remaining actions just as a failed click does.